Four behaviors of the Zoom Video SDK for Web can be switched with optional boolean flags. Keeping the screen from sleeping is `stayAwake`, forcing multi-video mode is `enforceMultipleVideos`, and turning on WebRTC mode for HD is `webrtc`. The fourth, `patchJsMedia`, patches JS media, and the API reference in the partner-built Zoom plugin for Claude recommends setting it to `true`. Together these flags form the `InitOptions` interface.

```typescript
const options: InitOptions = {
  patchJsMedia: true, // recommended
  webrtc: true,       // WebRTC mode for HD
  stayAwake: true,    // prevent screen sleep
};
```